**Is re-sending the paused content enough once Resumable Messages is enabled?** That's how I've always handled `pause_turn`, so I planned no changes for my batch job.

One change is needed. `pause_turn` is the stop reason the Claude API returns when it pauses the server-side loop that runs server tools such as web search. In a batch, it appears when the loop reaches the per-turn iteration limit, and a follow-up request with the returned content normally continues the turn.

For a batch request that enables Resumable Messages, a beta feature, you continue the `pause_turn` result in a later batch, and that request carries two things: the paused content and the result's resumption token. Store the token alongside the content when you process batch results.